**Q: I'm new to Code in Claude Desktop. The Browser pane takes up a lot of room, but I want to keep an eye on it while I chat. Do I have to close it?**

No, you can minimize it. Claude Desktop v4.23118.0 (2026-11-05) added a Minimize button to the Terminal, Browser and iOS Simulator panes in Code. A minimized pane stays as a small live view in a corner of the chat, or in the session rail when the rail is shown. You can expand it again or close it, and when it sits in a corner you can also move and resize it. At that release, the feature was not yet available in third-party deployments.